To control spending, a contractor automating an accounting firm's invoice entry stops offering her agent its expensive consultant model after a set number of uses. The very next request fails with a 400 error.

The cause is leftover history from the Claude API's advisor tool (beta), which lets an executor model consult a higher-intelligence advisor model. Each consultation leaves a `server_tool_use` block with `name: "advisor"` and an `advisor_tool_result` block in the `messages` array. Once the advisor tool is dropped from the `tools` array, those blocks become orphaned, and the API returns a 400 on the next request because the referenced tool is no longer declared.

Anthropic's May 13, 2026 guide to computer and browser use lists three ways this happens: hitting a conversation-wide cap, changing config, or switching models. Its remedy is to strip both block types from the history before sending.